**I've always stuffed every manual and tool definition into each Claude API request, just in case. Is there a better habit for keeping input costs down?**

There is, and it is called progressive disclosure: send the model what the task needs and let it fetch the rest. A large reference document can move behind a tool or skill so sections are retrieved on demand, and rarely used tools can load through tool search with `defer_loading`. Every technique under this principle has conditions for skipping it. Leave the document in place if most calls consult most of it, since a document in the cached prefix is cheap, or if your eval shows misses on rules the model must now look up. Tool search pays once schemas pass roughly 10K tokens, and below that the search step is overhead.